**Q: Our devices block essential telemetry, so I assumed Claude Desktop records nothing at all when it crashes. Is that right?**

No. For third-party (3P) deployments, that changed in Claude Desktop v18.19841.1 (2026-12-01). Devices that block essential telemetry began to log app crashes and some errors on the device itself. They don't send those logs. They also keep crash dumps on disk until the dumps are logged, and a crash dump can hold conversation text.

The same release added details of recent app crashes and errors to the diagnostic report, so that report is a place to look when you investigate a crash.